Lazy AI set out to serve two groups with its platform, which uses Claude to build web applications from conversational prompts. For newcomers, it aimed to open up web development, a field that traditionally often required formal training and coding experience. For experienced developers, the aim was to let them focus on more complex, high-value tasks.